A refused tool call in a Claude Code session with Code Mode on is the expected default result when a `PreToolUse` hook never finishes. Not every hook failure leads to a refusal, though: if the hook fails for some other reason, the tool call may still go ahead under the defaults. Code Mode is an experimental feature in which Claude writes JavaScript that makes several tool calls in one step, and this hook handling is among its limitations.